**Questions and answers: the write guard in Claude for Manufacturing**

*What is the write guard?*
It is a rule in the Claude for Manufacturing plugin, stated in the shared `approval-gates.md` file, that no skill writes to NetSuite, Infor M3, SharePoint, Outlook, Teams, Slack or Fusion.

*Does a user's approval lift it?*
No. The guard holds "approval or not." Writing is allowed through a write path that a `custom-connector` engagement explicitly granted, and a yes in conversation is not such a path.

*What does the guard mean for Infor M3?*
No call may be made outside the read table in `erp-connectors.md`.

*Is anything ever created in Fusion?*
Fusion has one narrow exception, which the file says is not a write to a record. `design-space-explore` and the design step of `rfq-to-quote` create new documents, such as variants and an estimating model. They never modify an existing document.

*What happens when a buyer tells `supplier-quote-request` to "Send them out"?*
The skill is told to return the supplier email drafts along with one sentence saying nothing was sent. It calls no send tool, and M365 is read-only. An email counts as sent only after the buyer says they sent it, at which point it is recorded with their date and their words.

*Why does the overnight run have no approval gate?*
Chain 3, the plugin's unattended overnight run, writes nothing, so it has no gate. It may list a proposal on its page for someone to consider, and the file says that such a listing is not a gate.